**What a HIPAA-covered nonprofit can still do with Claude without Enterprise**

Grant writing, board reports, policies and program summaries with identifying details removed are all open to a HIPAA-covered nonprofit that hasn't moved to Claude Enterprise. The firm limit is protected health information (PHI): none of it should be entered. That is the arrangement on the Claude Team plan, where a Business Associate Agreement with Anthropic isn't available. An organization that finds PHI at the center of its intended Claude work should raise the Enterprise plan with Anthropic's sales team.